A self-hosted environment in Claude Code (public beta on Team and Enterprise plans) runs cloud sessions on your own infrastructure. The work is done by a runner, a process that you deploy. Left unconfigured, the runner does three things for a session: it clones the session's repository, spawns Claude Code, and cleans up. When those defaults don't fit, the platform engineer operating the runners can use wrapper scripts for per-session credentials, lifecycle hooks, and on-demand runner spawning.